A beekeeping association sends members a monthly newsletter drafted by Claude through a Go program. The program reads the reply piece by piece, but the email step needs one whole message, so the volunteer maintainer went looking for a method on the stream that returns the finished result.

The Claude API Go SDK's stream has no `GetFinalMessage()`. The finished message is assembled by accumulation: an empty `anthropic.Message{}` is declared before the loop, and each event from `stream.Current()` is passed to its `Accumulate` method, whose returned error is checked every time.

```go
message := anthropic.Message{}
for stream.Next() {
    if err := message.Accumulate(stream.Current()); err != nil { log.Fatal(err) }
}
if err := stream.Err(); err != nil { log.Fatal(err) }
```

Here `stream` comes from `client.Messages.NewStreaming(ctx, params)`. The declaration sits outside the loop so that the same `message` receives every event.